# Troubleshooting Amazon Bedrock Setup in Claude Code

**`/setup-bedrock` is missing from the command menu.**
This is expected before Amazon Bedrock is switched on. Claude Code hides the command from the menu until `CLAUDE_CODE_USE_BEDROCK=1` is set. It still runs if you type the whole name:

```
/setup-bedrock
```

The command opens the Amazon Bedrock wizard, the guided setup for the connection. It is the way in when you are already signed in and `claude` shows the chat prompt instead of the login prompt.

**I chose the wrong region, or I need different credentials or models.**
Run `/setup-bedrock` again. You can do so at any time to change credentials, region, or model pins. The wizard asks for a region, checks which Claude models the account can invoke, and offers to pin them. On a repeat run, the pin step starts from your current pins.

**The wizard finished, but `~/.claude/settings.json` shows no Amazon Bedrock values.**
Check whether `CLAUDE_CONFIG_DIR` is set. When it is, the wizard writes to `$CLAUDE_CONFIG_DIR/settings.json` instead. In either file, look in the `env` block, which is where the result is saved. Because the values are stored there, you do not need to export environment variables yourself.

**I want Amazon Bedrock in the Code tab of the Claude Desktop app.**
For that tab, the Desktop app itself has to be configured. With an app that your organization installed, the administrator configures it for Amazon Bedrock. With an app that you install yourself, follow the single-machine setup steps and enter the Amazon Bedrock connection and model values.